A developer setting up authentication to Claude Platform has a choice to make, because more than one credential type exists and each suits different cases. How many are there? Three. A developer can sign in through interactive OAuth login, supply an API key, or use Workload Identity Federation (WIF).